**Does setting plugin availability cover all our plugin-related controls?**

*I've gone through every plugin in our Claude Enterprise organization and chosen who gets it. Can I call the job done?*

Not entirely. Plugin availability is the setting that makes a plugin hidden, available to install, installed for everyone, or required for members in claude.ai and Cowork. In a Claude Team or Enterprise organization, four related areas are controlled separately from it:

* **Connectors**, chosen at **Organization settings > Connectors**
* **Claude Code policy** for the command line, set with managed settings
* **Monitoring**, which exports members' Cowork activity to your OpenTelemetry collector
* **Directory submissions**, made through the developer portal

Each of these needs its own decision if it matters to your organization.